Someone with authority over the cloud account has to take part when you link it to an Anthropic organization through the Verification Portal, since verification access is granted from within the cloud. For an Azure subscription, that means a directory admin and subscription owner. A Google Cloud project calls for a project owner, while an AWS account calls for an AWS account admin.